**Break it on purpose first**

Adding a `system` prompt on only the third request of a session is one deliberate change that should invalidate earlier thinking blocks on a Claude model with preserved thinking, such as `claude-opus-5-6`. Making a change like that, through your own code and in a session where the model actually thinks, shows whether your test detects prefix check failures; trust it only after it has failed once. You want the full set of invalid blocks from this step, not just the first. On the Claude API you get it by setting `thinking.block_binding.prefix_mismatch_behavior` to `"drop_block"` with the beta header `thinking-binding-controls-2026-08-01`.